`members.add`, reached through `client.organization.workspaces` in the Anthropic Python SDK, puts a user into a Claude Platform workspace with a chosen role. The workspace ID is positional, while `user_id` and `workspace_role` are keywords. Admin API credentials are required.

```python
import anthropic

client = anthropic.Anthropic()

member = client.organization.workspaces.members.add(
    "wrkspc_01JwQvzr7rXLA5AGx3HKfFUJ",
    user_id="user_01WxYzAbCdEfGhJkMnPqRsTu",
    workspace_role="workspace_developer",
)

print(f"user_id: {member.user_id}")
print(f"workspace_role: {member.workspace_role}")
```

The result carries `user_id` and `workspace_role`.